Claude can still have a team's tools in a Slack channel after the Bundle supplying them was removed from that channel. One cause is a second attachment, such as one on the workspace, which also reaches its channels. A Bundle is Claude Tag's named set of access, and a detach request in the Claude Tag API (beta, Claude Enterprise only) deletes a single Bundle target, leaving the rest in force. Check where the Bundle is attached before detaching it.